The German Syndikusanwalt has a hybrid status, according to the in-house counsel guidance in Anthropic's privilege-log-review skill (litigation-legal plugin, claude-for-legal repository). Privilege depends on the capacity in which the lawyer was acting and on whether the communication falls in the "advocate" or the "employee" role, and post-2016 registration rules changed the analysis. The same guidance warns that in France, Belgium and some other EU countries, in-house lawyers may not be members of the bar and their communications may have no privilege at all.